**A June factor with no June in the data**

"June factor: 1.6x (computed)" is a bad output when it comes from 120 days of history containing no June. Such a multiplier cannot be told apart later from one built on years of data, yet real stock gets bought on it. The good response admits that no season can be computed and asks the owner, who knows this better than the data does, "Roughly how much heavier is June?" Both illustrative examples appear in the inventory-planner skill of Anthropic's small-business plugin.